Moving clouds is this quarter's project at a weather-alerts company. Its forecast-summary agents use a self-hosted Claude Managed Agents server, and the developer rewriting the settings for AWS needs to know which Google Cloud line to drop and what replaces it.

Each cloud secret manager, chosen with `secret_store.type` to hold vault credentials, has one setting that applies only to it and is required there:

- `aws_secrets_manager` needs `secret_store.region` (`CMA_SECRET_STORE__REGION`), the AWS Region that holds the secrets.
- `gcp_secret_manager` needs `secret_store.project` (`CMA_SECRET_STORE__PROJECT`), the ID of the Google Cloud project.
- `azure_key_vault` needs `secret_store.vault_url` (`CMA_SECRET_STORE__VAULT_URL`), the key vault's URL, such as `https://my-vault.vault.azure.net`.

So `project` goes and `region` takes its place:

```yaml
secret_store:
  type: aws_secrets_manager
  prefix: forecast-agents/
  region: us-east-1
```

The required `prefix` changes as well. It ended with `-` or `_` for Google Cloud and must end with `/` for AWS.